# Questions from developers adopting `fallbacks` on the Claude API

**Who performs the retry, my code or the API?**
The API does. With server-side fallback, a beta on the Claude API and Claude Models on Google Cloud (Anthropic managed), a request that includes `fallbacks` and is refused by a safety classifier gets retried on another model on the server. Client-side fallback can't be combined with it: the SDK raises an error, so use a client with no middleware.

**My `claude-fable-5-2` request ended in a refusal and no other model ran. Why?**
Two conditions must both hold: the refusal came from a safety classifier, and the request carried `fallbacks`. Sending the `server-side-fallback-2026-07-01` beta without the field has no effect. If both held, the refusal still stands when its category is excluded from server-side fallback or, under `"default"`, when the category has no recommended model or none that you can access.

**The reply came from a model I didn't name. Is something broken?**
A response from an unexpected model is one of the troubleshooting cases Anthropic covers. Under `"default"`, the refusal's category selects the model, and Anthropic sets that routing and can change it. A list of named models puts the choice in your hands.

**Adding the field produced an error. What should I check?**
Errors on `fallbacks` are a documented case too. These return a 400 error:

- `"default"` sent with `server-side-fallback-2026-06-01`
- any `server-side-fallback` beta other than the `2026-06-01` and `2026-07-01` versions
- a list outside the range of 1–3 entries
- an entry key other than `model`, `max_tokens`, `thinking`, `output_config`, or `speed`